**Troubleshooting an unexpected starting model in Claude Code**

You launch Claude Code and find a model other than the one you chose earlier. Something may outrank your choice: an organization default, `ANTHROPIC_MODEL` in the shell, or project or managed settings. The session may be a resumed one, the save may have failed, or a newer model may have taken your pick's place. The choice may also have been temporary, since `--model` and the picker's `s` key cover a single session. To store a default, open the `/model` picker and press `Enter`.